**I assumed that integrating AI into my courses mostly comes down to being technically savvy. I'm a history professor, so am I starting from zero?**

No. The Claude Academy lesson "AI's impact and your discipline", from the course on teaching AI Fluency, locates the foundation for meaningful AI integration in three kinds of expertise that educators hold: disciplinary, pedagogical, and assessment expertise. By disciplinary expertise it means understanding your field's core values, its methods, and its ways of thinking, and it calls that understanding essential for navigating the disruptions that AI brings. In your case, knowing how historians think and work, how the subject is taught, and how students' learning is assessed is the base you build on.